**Distinguishing failures that happen mid-stream**

Once a streaming request to the Claude API has been answered with status 200, a later failure can't be assigned the class that an SDK uses for a status or a code. Code that must distinguish such failures looks at the `error.type` value carried by the event instead. This is how the Claude SDKs' shared rules, kept in the anthropic-sdk-rust CLAUDE.md, treat the stream's `error` event.